**Q: Once I have a state's main Medicaid manual index, I have its pharmacy and home-care policy too, don't I?**

Not in every state. The state Medicaid scrape checklist (`STATES.md`) in the anthropics/healthcare fraud-detection skill notes carve-outs, meaning service areas handled outside the main manual index. Pharmacy is carved to a pharmacy benefit manager (PBM) in Idaho, where the checklist gives the site idaho.fhsc.com, and also in Wyoming. Wyoming's home and community-based services (HCBS) waivers are on health.wyo.gov rather than on the wyomingmedicaid.com portal that holds its provider manuals. For Alaska, the checklist says HCBS/PCS is under DSDS and is absent from the billing manuals page, which holds about 45 per-service PDFs.